To keep a protocol's citations organized, Claude sorts them into six groups with set ranges. The largest groups are similar clinical trials (B) and background literature (D), at 10-20 each. FDA guidance documents (A) and regulatory references (F) take 5-10 each, while intervention documentation (E) takes 2-5. Device-specific references (C) number 5-10 and are included only when the intervention is a device. This scheme governs Section 11, References, in the clinical-trial-protocol skill of Anthropic's anthropics/healthcare GitHub repository.